# Decision guide: running Claude Code without auto mode's server checks

Auto mode in Claude Code relies on a classifier, mostly run by the server, to check actions before they execute. From February 16, 2027, a session lacking the server's checks leaves those actions to your approval, or Claude Code denies them.

**Is your session affected?** Examples include:

- a session using a non-Claude model, which Anthropic doesn't support
- a session behind a gateway that doesn't forward what the checks need
- a session in a region that doesn't have the checks yet

**Is your work mostly reading and editing?** Read-only actions and most file edits in the working directory still run without a prompt, except on protected paths. The friction falls on actions auto mode would check, including shell commands that change something.

**Would plan mode sidestep it?** No, not when plan mode uses auto mode's checks. It shows the same approval prompts or denials in these sessions.

**Are you working interactively?** You can switch permission modes to avoid the prompts.

**Is it a `-p` or Agent SDK run?** Use `dontAsk` mode together with allow rules.

**Do you want to skip the server's checks on purpose?** `CLAUDE_CODE_AUTO_MODE_SERVER=0` won't do that after the cutoff. From February 16, 2027, at 18:00 UTC, Claude Code v2.1.345 or later with that setting sends none of its own classifier requests on any provider, and outside cloud sessions it ignores the `0` and has the server check each action that needs it. Choose Manual or Accept edits mode to avoid those checks for most actions, keeping in mind that accept edits mode has no safety check.